**QuickBooks won't connect in Claude for me, and my business partner gets asked to reconnect over and over. Fixes?**

These two problems with Intuit QuickBooks in Claude have slightly different fixes.

If you can't sign in or connect, check that the Intuit account you're using has access to your QuickBooks company. Then disconnect QuickBooks in Claude and connect it again.

For your partner's repeated reconnect prompts: disconnect QuickBooks, wait a moment, then reconnect once.

To disconnect, go to Plugins (claude.ai/plugins), find "Intuit QuickBooks," click the "..." button, and click "Disconnect."